Luis is on a Claude Pro plan. His brother, also a Claude user, shared a tool that tidies up a downloads folder. Luis installed it on his computer, but it never asks for the right to touch his files.

The cause is a restriction in Install as app, the Claude Desktop beta feature that turns an artifact into a desktop app. Running programs and reading, changing, or deleting files requires the "Full access to this computer" permission. Claude generally doesn't allow an app to request full access if someone outside the user's organization wrote part of it, or if Claude can't confirm who made it.

On Free, Pro, Max, and Ultra plans, "outside your organization" means any user other than the person installing the app. For Luis, his brother counts as an outsider. Luis can describe a folder-tidying app to Claude in his own chat instead.